An administrator at an organization on the Claude Enterprise plan wants to see how analysts have been using Claude in their spreadsheets. He searches the Enterprise audit logs, finds nothing from Excel, and wonders whether he missed a setup step or needs new credentials.

He is looking in the wrong feature. Claude for Excel activity is not included in Enterprise audit logs. Audit logs and the Compliance API are separate features, and the Compliance API is the one that covers the add-in: for Enterprise organizations with the Compliance API enabled, Claude for Excel sessions are included in it.

His organization already has the Compliance API enabled, so the coverage requires no additional setup. The same Compliance Access Keys, the keys his team already uses for that API, apply to Claude for Excel sessions. The coverage depends on both conditions: an Enterprise organization, with the Compliance API enabled.